# Events, streams and messages: three units of streamed output

Code that streams from the Claude SDK tool runner deals with three units. The tool runner, in beta on every model, runs your tools when Claude calls them and manages the exchange with the API.

An **event** is the smallest unit, one increment of a response. A **stream** holds the events of one turn, and it is the object the runner yields on each iteration once streaming is enabled. An **accumulated message** is a turn's content gathered together. In the Python and TypeScript SDKs the stream type is `BetaMessageStream`, and it gives access to both events and the accumulated message.

The structure of the code mirrors these units. In Python, the runner is created by `client.beta.messages.tool_runner` with `model="claude-opus-5-6"`, `max_tokens=1024`, `tools=[calculate_sum]`, a `messages` list and `stream=True`, where `calculate_sum` is your tool:

```python
for message_stream in runner:                  # streams
    for event in message_stream:               # events
        print(event)
    print(message_stream.get_final_message())  # accumulated message

print(runner.until_done())
```

TypeScript arranges the same levels asynchronously. Its runner comes from `client.beta.messages.toolRunner({ model: "claude-opus-5-6", max_tokens: 1024, messages, tools: [calculateSumTool], stream: true })`, with `messages` and `calculateSumTool` defined beforehand:

```typescript
for await (const messageStream of runner) {        // streams
  for await (const event of messageStream) {       // events
    console.log(event);
  }
  console.log(await messageStream.finalMessage()); // accumulated message
}

console.log(await runner);
```

Pick the unit that matches the job. Display code that updates while a response is arriving belongs in the inner loop. Code that needs a whole turn belongs after it, working from `get_final_message()` or `finalMessage()`. The two examples differ in their last line: Python calls `runner.until_done()`, and TypeScript awaits `runner` directly.